Continuous use does not always keep a Claude for Government session alive. A user can be working the whole time and still be prompted by the browser tab or Claude application to sign in again, and the expired session then disappears from the web portal's **Sessions** list on its own, just as one ended by inactivity does. The cause is the maximum session length, an optional limit that the agency or organization sets alongside the idle timeout.